`error_code`, found at `error.details.error_code` in Claude Tag API error responses, holds values such as `credential_already_exists` and `domain_already_exists`. More values might be added at any time. Code should accept one it doesn't know as a plain string, not fail on it, and handle that response according to its HTTP status. The Claude Tag API is in beta and is available to Claude Enterprise organizations only.